A municipal gym runs a chat assistant, built on the Claude API, that answers questions from its membership terms. Members keep phoning the front desk after chatting. They have read "You can freeze your membership for two months" and want proof that the terms really say so. The manager would like to check the answers too.

Citations in the Claude API fit this need. With citations, Claude's answer about a document arrives with quotes from that document and the location of each quote. The developer sends the membership terms in a document block, the kind of block that carries a PDF or plain text, and adds `"citations": {"enabled": True}` to it. The app can then show the terms' own sentence beside Claude's words, so members and staff can double-check the answer.